**Asking two Managed Agents agents the same question**

Running one question through both a multiagent team and a single control agent takes one environment and two sessions. The Claude Cookbook orchestrator-pattern notebook creates the environment once and passes its id to each session, changing the agent. With the Python SDK's beta API, each run is two steps: open the session with `client.beta.sessions.create`, then post the question with `client.beta.sessions.events.send`.

```python
env = client.beta.environments.create(
    name="research-fanout",
    config={"type": "anthropic_cloud", "networking": {"type": "unrestricted"}},
)
session = client.beta.sessions.create(agent=solo.id, environment_id=env.id, betas=BETAS)
client.beta.sessions.events.send(
    session.id,
    betas=BETAS,
    events=[{"type": "user.message", "content": [{"type": "text", "text": QUESTION}]}],
)
```